**New to this library. Where's the knob for how many times a failed Claude request is tried again in PHP?**

The knob is `maxRetries`, a request option in the Anthropic PHP SDK that you build with `Anthropic\RequestOptions`. The SDK's default is up to two retries. You can set the option on the client, where it becomes the default for all requests, or on a single call. A value of 0 disables retries.

```php
use Anthropic\Messages\Model;
use Anthropic\RequestOptions;

// All requests: no retries
$client = new Client(requestOptions: RequestOptions::with(maxRetries: 0));

// One request: up to five retries
$result = $client->messages->create(
    maxTokens: 1024,
    messages: [['role' => 'user', 'content' => 'Draft a release title.']],
    model: Model::CLAUDE_OPUS_5_6,
    requestOptions: RequestOptions::with(maxRetries: 5),
);
```

Both levels use the same named parameter, `requestOptions`.